**Running `claude --worktree` more than once**

`claude --worktree` starts a Claude Code session in a git worktree, a separate working directory with its own files and branch. Running it again in another terminal with a different name starts a second isolated session alongside the first. The name is optional. Leave it out and Claude generates one, such as `bright-running-fox`.

```bash
claude --worktree
```